Lindiwe leads a mobile app team whose repositories accept connections only from the office's addresses. Before turning on Claude Code cloud sessions and Code Review, she assumes that they will connect through her developers' laptops and so pass the filter.

They won't. Cloud sessions in Anthropic-hosted environments, and Claude Code's Code Review, connect to repositories from Anthropic-managed infrastructure. The office address isn't where the requests come from.

What Lindiwe allows depends on where the code lives. A GitHub Enterprise Cloud organization that restricts access by IP address enables IP allow list inheritance for installed GitHub Apps and also adds an entry for Anthropic's outbound IP addresses. A GitHub Enterprise Server instance behind a firewall allowlists those outbound addresses as well. Sessions in a self-hosted environment have their own network paths, but Code Review still connects from Anthropic's side.